**Coming from JSON hashes: why does my Ruby response handling misbehave?**

*I'm used to parsed JSON where `type` is a string and missing fields are nil. With the `anthropic` gem that habit gave me silent blanks first, then a crash when I removed the check. What's different?*

The Anthropic Ruby SDK returns `message.content` as an array of block objects of different classes, such as TextBlock, ThinkingBlock and ToolUseBlock. Two habits need changing.

First, `.type` is a Symbol. Comparing it with the string `"text"` never matches, which explains the blanks; compare with `:text`. Second, `.text` doesn't return nil on other blocks. It raises NoMethodError on any entry that isn't a TextBlock, which explains the crash.

```ruby
message.content.each do |block|
  puts block.text if block.type == :text
end
```